An engineering director at a logistics company has a decade-old service that everyone agrees should move to another language. Each trial run with AI agents produces code that her team patches by hand, file after file, and she wants to know how others have handled ports of this size.

Anthropic published a step-by-step guide on July 16, 2026, titled "How Anthropic runs large-scale code migrations with Claude Code." It sets out the six-step process Anthropic said it now uses for large migrations with AI agents, drawn from what its own ports taught it. The guide's core insight addresses her habit directly: "you don't fix the code. You fix the process (loop) that produced the code." For her team, that means changing the rules and verification loops that the agents follow, rather than hand-patching each bad file.